Pairing a tool's output with the call that produced it is a matter of matching IDs across two roles. In transcripts of sessions on users' machines, which the Claude Compliance API provides to Claude Enterprise organizations, the assistant message holds the `tool_use` block and a user message holds the `tool_result`, linked by `tool_use_id`. The call's arguments arrive as a JSON-encoded string in `input`, such as `"{\"file_path\":\"tests/auth_test.py\"}"`. Both blocks live in `content`, next to `id`, `role`, `model`, `created_at`, and `provenance`, on entries typed `compliance_local_session_message`.

```json
{
  "type": "tool_result",
  "tool_use_id": "toolu_01AbCdEfGhIjKlMnOpQrSt",
  "name": "Read",
  "is_error": false,
  "content": [
    {
      "type": "text",
      "text": "def test_login_expiry():\n    ..."
    }
  ],
  "truncated": false
}
```